Aisha runs the product team for a property-management platform that drafts updates for clients all day. In her tests, drafts from Claude Haiku 4.5 weren't good enough to send, but she doesn't want the wait or the cost of a top model for such everyday writing.

The middle option is Claude Sonnet, which offers a balanced combination of intelligence, speed and cost and works well for most production work. The current Sonnet model is Claude Sonnet 5. Her developers select it on the Claude API by setting the `model` parameter to `claude-sonnet-5`.

Sonnet is the step up when Haiku's quality doesn't hold on a set of representative examples. If Claude Sonnet 5 produces drafts that Aisha would ship, the team can stop there without paying for Claude Opus 5, which is slower and costs more.